A content strategist is setting up AI drafting for emails, proposals and social posts, and wants to know how a draft gets tuned to each format. The brand-voice-enforcement skill in Tribe AI's Brand Voice plugin tells Claude to calibrate against its before/after examples, which cover a cold outreach email, a follow-up email, an enterprise proposal executive summary, a LinkedIn post and an internal Slack message. There are five steps:

1. Match the content type to the closest example.
2. Note which voice attributes are most active for that type.
3. Apply the tone settings: formality, energy and technical depth.
4. Check the "We Are Not" boundaries so the content doesn't cross them.
5. Verify terminology compliance, with preferred terms used and prohibited terms absent.

The examples describe a fictional B2B SaaS company, so their data points, product names and metrics are replaced with the strategist's actual brand data.